No single beta header covers both server-side ways of summarizing older turns on the Claude API. Each kind has its own, which matters to a developer switching from one to the other. Threshold compaction, triggered by input token count, uses one header. For summaries that the application requests at a time it picks, known as compaction on demand, the header is `compact-2026-09-04`.